**`subscribeToStreams` in the Zoom plugin's RTMS bot example**

`subscribeToStreams` requests meeting media in the RTMS (Real-Time Media Streams) bot example of the Zoom plugin, part of anthropics/knowledge-work-plugins. It sends one JSON message of type `subscribe` over the media WebSocket, listing all five available streams: audio, video, transcription, share and chat.

```javascript
mediaWs.send(JSON.stringify({
    type: 'subscribe',
    streams: ['audio', 'video', 'transcription', 'share', 'chat']
}));
```